The `thinking` parameter of a Claude Messages API request selects adaptive thinking when its value is `{"type": "adaptive"}`. In that mode, Claude determines for each request whether to think and for how long. In the Python SDK, the argument to `client.messages.create` looks like this:

```python
thinking={"type": "adaptive"},
```

With this value set, a single request works on both groups of supported models: those that think by default and those that think only when asked.